Claude Opus 4.7, Claude Opus 4.6, Claude Sonnet 4.6 and Claude Opus 4.5 each support the computer use tool (screenshot, mouse and keyboard control of a desktop) in exactly one version, `computer_20251124`. Requests using that version must include a beta header. The `computer_toolset_20260801` toolset, which needs no beta header, is therefore not an option for these four models on Claude Platform.